For a school district's bulk texting app, a developer wrote a small tool that pings the principal with "Send this closure notice?" and told the agent to use it before messaging parents. It is a polite convention, and nothing enforces it.

With async tools in Claude Managed Agents (beta, header `managed-agents-2026-04-01`), the agent calls tools from scripts, and a custom tool that asks a person for approval doesn't stop the agent's other work. The sending call can run while the question is still open.

The approval belongs on the action itself, and there are two ways to put it there. One is to set `always_ask` on the tool that performs the action, so that the call doesn't start until you allow it. The other is to check the approval in your code that performs the action. Here the texting backend refuses to send until its records show the principal's answer.